A theatre's rehearsal-planning bot could look things up online as soon as its developer listed web search in the request. He listed the text editor tool the same way, Claude asked to change the call sheet, and the file on disk stayed untouched.

The two tools split responsibility differently on the Claude API. Web search is server-side: the developer declares it in `tools`, and it runs entirely on Anthropic infrastructure. The text editor is client-side. For such a tool, Anthropic defines the name, the schema and Claude's usage pattern, but execution belongs to the harness, meaning the developer's own code that handles Claude's tool calls.

The fix is to have the bot carry out the edits that Claude requests. Anthropic provides reference implementations of client-side tools to work from.